# Code review: a tiled shader backdrop that never animates

**Change under review:** a Claude Code mod in JavaScript that draws an animated backdrop in the Desktop app's Code tab. The `Shader` element (Claude Code v2.1.326 or later in the Code tab) runs a shader file on the GPU and draws the result over a child `Svg`. The author reports seeing only the `Svg`, with reduced motion confirmed off.

```javascript
return Shader({
  module: './glow.ts',
  values: { warm },
  children: [Svg({ source: TILED, alt: 'A tiled background' })],
})
```

**Comment 1: `TILED` uses `feTile`.** Certain SVG content stops the shader from running, and `feTile` and lighting filters are both examples. Test by substituting the single-rectangle source from the `glow` example mod:

```javascript
const STILL =
  '<svg xmlns="http://www.w3.org/2000/svg"' +
  ' viewBox="0 0 1 1" preserveAspectRatio="none">' +
  '<rect width="1" height="1" fill="#1a3a9c"/>' +
  '</svg>'
```

Should the animation appear with `STILL`, go back to `TILED` and take the blocking content out of it.

**Comment 2: `glow.ts` contains a `while` loop.** Shader files are a subset of TypeScript with no `while` loops, recursion, or imports from other files. A file that breaks a rule leaves the backdrop on its `Svg`. Please run `claude plugin validate` on the mod's directory from a shell. The output names the offending line, and that is the line to fix.

**Comment 3: check the cost verdict as well.** The same command judges how heavy the shader is. If it prints `needs a fast GPU`, the shader may not run, and users again get just the still picture. The output ranks lines by cost, so simplify from the top of that ranking and rerun until it says `runs on any GPU`.

**Verdict:** changes requested. Attach the final `claude plugin validate` output.